Anthropic's 2026 State of AI Agents Report found that 80% of organizations reported measurable economic returns already arriving from their AI agent investments. The report described these returns as "not projected value or pilot results, but actual ROI" (return on investment). Another 1 in 10 said they expected agents to deliver more economic impact in the future. The figures reflect respondents' own answers in the late-2025 survey conducted with the research firm Material.